**The Federal Register API in `reg-feed-watcher`**

The Federal Register API is one of the free feeds used by the `reg-feed-watcher` skill in anthropics/claude-for-legal. The skill gives its address as:

```
https://www.federalregister.gov/api/v1/documents
```

According to the skill, it covers all US federal agencies and can be queried by agency slug (an agency's identifier in the API), date range and document type. It returns structured data: document type, title, abstract, effective date, citation and, for NPRMs (proposed rules), the comment deadline.